A construction firm's site assistant mixes its own materials function with tools that the Claude API runs, and the team wants one checklist for answering a `tool_use` response in which such a server tool is still waiting. The follow-up Messages API request contains:

1. The earlier messages.
2. The response's `content`, unchanged, as an `assistant` message.
3. A user message holding only `tool_result` blocks, one for each client `tool_use` block.
4. The same `tools` array, so that the waiting tool stays defined.

Two additions are conditional. Send the container ID back if the response includes a `container`, and send the same `mcp_servers` if the waiting block is `mcp_tool_use`. A loop that applies this to every `tool_use` response needs no detection of waiting server tools. Requests that enable Resumable Messages (beta) follow that feature's steps instead.